Risk triage is step 4 of the `/matter-intake` skill in the litigation-legal plugin (anthropics/claude-for-legal). It rates severity as high, medium or low and likelihood as high, medium or low, using the bands defined in the plugin's config file, `~/.claude/plugins/config/claude-for-legal/litigation-legal/CLAUDE.md`. A matrix turns those two ratings into an overall risk rating of high, medium, low or critical. The step also records a best-estimate range for damages exposure and any non-monetary exposure, such as an injunction, a consent decree, publicity or precedent.